**Q: I was poking around the claude-code-action repo and found a file called review-pr.md under .claude/commands. What does it do?**

That file, `.claude/commands/review-pr.md` in the GitHub repository anthropics/claude-code-action, defines a command for reviewing pull requests. Its frontmatter, the metadata block at the top of the file, gives this description:

```
description: Review a pull request
```

The body of the file is a set of instructions for Claude. It opens with "Perform a comprehensive code review using subagents for key areas:" and then lists the subagents to use. So the command has Claude split the review of a pull request among several subagents, each covering one key area such as performance or security.